A retired paralegal named Gus, who uses Claude to draft letters, had spent years watching official-looking documents turn out to be defective. He wondered whether Anthropic would treat any paper bearing a government letterhead as an automatic order to release user data.

Anthropic does not work that way. Its policy for handling governmental requests for user information says Anthropic evaluates each request to ensure that it is legally valid. The check applies request by request, so arriving from a government source is not by itself sufficient. This review supports the broader rule that Anthropic discloses customer or end-user information only in accordance with valid legal process, such as a validly issued subpoena or warrant, with an exception for emergencies that Anthropic believes may result in imminent physical harm or death and that prompt disclosure may avert.